**`tag_session()` in the Python Agent SDK**

`tag_session()`, part of the Python Agent SDK (package `claude-agent-sdk`), attaches a tag to a stored session. It is synchronous, so it is called without `await`, and it returns `None`.

```python
def tag_session(
    session_id: str,
    tag: str | None,
    directory: str | None = None,
) -> None
```

Both `session_id` and `tag` are required. Giving `None` as `tag` clears the session's tag. Calling the function repeatedly is safe, since the most recent tag wins. If `directory` is left out, every project directory is searched for the session.